**Q: What happens if our files are missing a number the grant report asks for?**

You get a placeholder. When a report needs a figure or an explanation that isn't in your documents, the `/grant-reporting` skill in Claude for Nonprofits, used in Claude Cowork, adds a placeholder in brackets. Claude also asks you for what the documents can't explain, such as why a result came in under the goal. Wherever the draft has a placeholder, add the missing figure or write the explanation yourself. If a result fell short or a budget line ran over, talk to your program officer before you submit the report.